**Where tools, resources and prompts get registered in an SDK v2 MCP server**

All of a Model Context Protocol server's tools, resources and prompts are registered in one place when the server uses `@modelcontextprotocol/server`, v2 of the MCP TypeScript SDK: on a new `McpServer` created inside a factory function. A shared instance living outside that function should never receive registrations. Invoking the factory is the job of the transport entry points, `serveStdio` and `createMcpHandler`, so the developer only hands it over by reference. The mcp-builder skill's v2 guide names this function `createServer()`.

```typescript
serveStdio(createServer); // passed by reference, not called
```